**Did someone change the organization's configuration?**

On Monday morning, several staff at an architecture practice tell IT lead Farah that Claude seems set up differently from Friday. Four people share admin duties, and she would rather check a record than message each of them.

The Compliance API's activity feed has a type for this. `claude_organization_settings_updated` records that organization settings were updated. Farah filters the feed to that type:

```http
GET /v1/compliance/activities?activity_types[]=claude_organization_settings_updated
```

The endpoint lists activities for the authenticated tenant, which is the caller's parent organization or, for an organization with no parent, the organization itself. Results are paginated, and a page can be shorter than `limit` while `has_more` is still `true`. Farah should keep paging until `has_more` is `false` before concluding that nothing changed.